`clips.md`, the Clips reference in the rest-api skill of the partner-built Zoom plugin for Claude, is intended for endpoint discovery and inventory. It draws a line between itself and the skill's `examples/` folder, which it refers to as `../examples/`. That folder is for orchestration patterns, and the reference says it should not be used as the canonical source of path names for the Zoom Clips API.